**Gateway alias doesn't unlock the 1 MB skill limit**

*Q: Our gateway alias routes to Claude Opus 5.5, and I set `anthropicFamilyTier` on it, yet skill scanning in Claude Desktop on third-party (3P) still refuses skills over 400 KB. Why?*

`anthropicFamilyTier` has no effect on the size limits. The 1 MB limit requires a model ID that providers use, like `claude-opus-5-5` or `us.anthropic.claude-sonnet-5-5`.

For another ID that routes to a model allowing larger skills, such as a gateway alias or an Amazon Bedrock application inference profile ARN, set `behavesAs` on that ID's `inferenceModels` entry. Pick the value that matches the underlying model: `claude-opus-5-6`, `claude-opus-5-5`, `claude-sonnet-5-6`, or `claude-sonnet-5-5`. Your alias needs `claude-opus-5-5`. Be aware that `behavesAs` also changes how sessions on that ID behave.